Sim Francisco is a digital twin, or working model, of San Francisco's population, and it took second place at the Claude Opus 4.8 Build Day hackathon in June 2026. It contains 10,000 synthetic residents drawn from US Census data. Each has their own demographics, personal history and worldview, is placed on a map of the city, and reacts to news in real time. When asked a question, Sim Francisco polls the entire synthetic electorate neighborhood by neighborhood.